A role that was never granted, a role that covers too little, and a VPC Service Controls perimeter that blocks the request all show up the same way when Claude calls a Google API such as `storage.googleapis.com`. With a Google Cloud identity connection in Claude Tag, each of them surfaces as a permission error on the API call. Review the IAM role grant, and check whether the project holding the resource sits inside a perimeter that restricts the API.